**Q: I'm mapping Anthropic's enforcement status for my customers' user profiles in the Claude API. If a value shows up that my code doesn't know, I can treat the customer as unrestricted until I ship an update, right?**

No, an unrecognized value should be read as `restricted`. A user profile registers one end customer of your platform with the Claude API, and `UserProfileEnforcementStatus` is Anthropic's enforcement status of that profile. It takes four values:

```
UserProfileEnforcementStatus = "unrestricted" or "pending" or "restricted" or "banned"
```

More values may be added, so your mapping needs a default branch. Handle `unrestricted`, `pending`, `restricted` and `banned` explicitly, and send anything else down the same path as `restricted`.